**Federation profiles and the scope on their rule**

A federation profile gives the Anthropic Terraform provider access on the Claude API according to its federation rule's OAuth scope. With `workspace:developer`, it manages Claude Managed Agents resources, and no other scope works for those. With `org:admin`, it manages organization resources such as workspaces and service accounts. Tokens obtained through the federation environment variables are treated as federation profiles. A token placed in `ANTHROPIC_AUTH_TOKEN` or the provider block's `auth_token` is treated as whichever credential produced it.